**Q: My resume call got a 529 with `resumption_token_check_unavailable`. I figured that means the token is dead and I have to restart the turn. Correct?**

No. Send the request again with the same token. In Resumable Messages (beta on the Claude Platform), a resuming request, the one that carries a resumption token, should be resent with that token in each of these cases:

- a 429 error
- a 5xx error, which includes a 529 with the code `resumption_token_check_unavailable`
- a stream `error` event
- a response that never arrives

A 400 error with a `resumption_` code is a different case: each such code has its own fix, so read the code before retrying.